A data analyst named Tomás is starting a personal toolkit for Claude Code. He has been creating folders by hand, and he wants the result available each time he opens a session.

The shell command `claude plugin init` scaffolds a starter plugin in his personal skills directory, `~/.claude/skills/`:

```bash
claude plugin init my-tool
```

It creates `~/.claude/skills/my-tool/` with a `.claude-plugin/plugin.json` manifest and a root `SKILL.md`, then prints:

```text
✔ Created plugin "my-tool" at ~/.claude/skills/my-tool
It will auto-load next session as my-tool@skills-dir. Run /reload-plugins to load it now.
```

From the next session on, the plugin loads by itself as `my-tool@skills-dir`. To use it in a session that is already open, Tomás runs `/reload-plugins` there. Automatic loading doesn't happen if his administrator has blocked skills-directory plugins.